**Where does the long-run cost of an eval come from?**

We're planning evals for a Claude feature and budgeting mostly for writing the test questions. Is that the expensive part?

Over time, grading is the cost to design around. The Claude Cookbook recipe "Building evals" (March 3, 2024) identifies two things that can be time consuming and expensive. Writing questions and golden answers (the reference answers that outputs are compared against) can take a lot of time, but it is typically a one-time fixed cost, since you very rarely rewrite them. Grading is paid again on every re-run, in perpetuity, and you will likely re-run the eval a lot. For that reason the recipe says evals that can be graded quickly and cheaply belong at the center of your design choices.